**The MCP HTTP+SSE transport: deprecation and migration**

The HTTP+SSE transport is a Deprecated feature of the Model Context Protocol (MCP) specification: it remains specified but is scheduled for removal. It was deprecated in specification revision 2025-03-26, and its migration path is the Streamable HTTP transport. The earliest removal of HTTP+SSE is the first revision released on or after 2026-09-03. That marks when it becomes eligible for removal, and the actual removal may happen later.